A Claude Sonnet 5.5 request on Anthropic's Google Cloud platform can ask the server to handle fallback with the `"default"` form, a capability that Vertex AI does not have. It is a beta on Claude Models on Google Cloud (Anthropic managed), and a rejection is possible, so code should have a second path. When the API refuses the field, the fix has two steps: drop it, then use `BetaRefusalFallbackMiddleware` from the SDK. The field in question is server-side `fallbacks`.